Redirecting or halting an agent that is already working is offered as extra practice in the Deal Desk starter README, part of Anthropic's Claude Managed Agents workshop. To steer mid-run, a participant sends another `user.message` during the run and observes the new instruction being taken up. To stop the run and later continue it, the README points to the same sending method, `sessions.events.send()`, and says it takes two events named `session.pause` and `session.resume`.